Mentioning an agent on Slack and having it do a task is among the uses Spotify engineers found for a tool first built with a different purpose. Its original assignment, as Spotify's Niklas Gustavsson recalled, was to make code changes automatically and to handle their scheduling and orchestration across every Spotify repository. The wider uses came from engineers who soon noticed it could do more. By the time Gustavsson spoke with Boris Cherny, that tool, Honk, had become far more ubiquitous inside Spotify.